`created_at`, `last_sync_ended_at` and `last_sync_read_sha` are fields of each plugin marketplace returned by the Claude API's List Plugin Marketplaces endpoint. The first two are RFC 3339 date-time strings, and the third holds a Git commit SHA:

```json
"created_at": "2026-03-14T09:26:53.589793Z",
"last_sync_ended_at": "2026-03-14T09:26:53.589793Z",
"last_sync_read_sha": "9fceb02d0ae598e95dc970b74767f19372d61af8"
```

Both `last_sync_` fields are null for a marketplace that is not synchronized from a repository. `last_sync_read_sha` is also null until an attempt has first read the repository. The Plugins API is for Claude Enterprise organizations only, excluding Claude Platform (Claude Console) organizations and those with HIPAA readiness enabled.